Most rows in a bike-sharing company's "who called Claude" table name a person or a service, but the oldest backend appears only as a key ID.

That backend uses a workspace key (legacy). Such a key is linked to no identity, so the Usage and Cost Analytics API (beta) treats the key itself as the `actor`, the identity a request is attributed to. Personal keys and service account keys differ: they act as their linked user or service account, and that identity is reported as the `actor`. For all three kinds, `api_key_id` holds the key's ID. Grouping by both dimensions in a Claude Console organization shows the relationship, here with the Python SDK:

```python
import anthropic

client = anthropic.Anthropic()

rows = client.beta.organization.analytics.usage.list(
    starting_at="2026-09-01T00:00:00Z",
    ending_at="2026-10-01T00:00:00Z",
    group_by=["actor", "api_key_id"],
)

for row in rows:
    print(row.group.actor, row.group.api_key_id, row.usage.requests)
```